**Q: Failed the final quiz on a Claude Academy course. Please tell me I don't have to sit through the entire thing again.**

You don't. Claude Academy has you retake only the quiz you missed. Your progress through the lessons is kept, and every quiz you passed earlier in the course remains passed, so the failed final quiz is the one item left between you and the completion badge.

You can normally try it again straight away, and the number of attempts isn't capped. The exception is when you've hit the daily limit on completion badges; the quiz then reopens at midnight US Pacific time.